Where should the next run begin? A robotics lab's developer, syncing Claude Enterprise cloud sessions to a team wiki, plans to take the highest activity time from the last batch and resume there.

That value is unsafe on the Compliance API remote session list (`GET /v1/compliance/apps/sessions/remote`). A session's `updated_at` can trail its real activity, by 1 hour or more during a long turn, and one session's time can be stored after another session's later time.

Use the job's own clock. Record when each run starts, then send `order_by=updated_at` with `updated_at.gte` set about 2 hours before the start of the last completed run. If that run began at 10:00 UTC, the next one uses about 08:00 UTC. A run is complete only after it reaches a `null` `next_page` and its transcripts have been fetched. The initial listing in the default order counts as a run.